**How do I let exactly one Azure workload exchange tokens for Claude API access?**

In the Workload Identity Federation rule, which lists the Microsoft Entra token claims Anthropic accepts, set `claims.oid` to the full object ID of that workload's managed identity as an exact value:

```json
"match": {
  "audience": "<APP_ID>",
  "claims": {
    "oid": "9f8e7d6c-1a2b-3c4d-5e6f-...",
    "tid": "<TENANT_ID>"
  }
}
```

The `oid` above is shortened for display; enter the whole GUID. The `audience` shown is the audience app registration's client ID, as used by v2.0 tokens. Setting `subject_prefix` to the same full object ID has an equivalent effect, and the Claude Console wizard fills in both.